**Letting Anthropic locate the keys through OIDC metadata**

For a workload on GKE, Cloud Run, EKS, GitHub Actions or Entra ID, Anthropic can find the token signing keys by following the provider's public OIDC discovery document. It reads `jwks_uri` from `/.well-known/openid-configuration` and retrieves the key set at that address. The base of that path is `issuer_url`, unless you give a `discovery_base` because the document lives elsewhere. In Claude Platform's Workload Identity Federation this is the default `jwks` setting, `discovery`:

```json
{ "type": "discovery", "discovery_base": "https://..." }
```